**Q: My `ant beta:worker` needs to reach files in a couple of folders outside `--workdir`. Will a symlink do it?**

Use `--allowed-root`, which version 2.21.0 of Anthropic's `ant` CLI (2026-12-16) added to `ant beta:worker poll` and `ant beta:worker run`. The `read`, `write`, `edit`, `glob` and `grep` tools can use each directory named with the flag, as well as `--workdir` and the session's memory stores. Pass an absolute path, and repeat the flag for more directories:

```bash
ant beta:worker poll --workdir /srv/work \
  --allowed-root /srv/shared \
  --allowed-root /srv/reference
```

A symlink alone won't work: a path that leads out of these directories, through `..` or a symlink, is still refused. Without the flag, nothing changes.